**Q: I'm new to three-dimensional science teaching. When I walk around during an investigation with the observation template from the `k12-lesson-plan-creation` skill, how do I know what each item is meant to check?**

Each item carries a prefix that tells you. The items are called look-fors, meaning specific student behaviors for the teacher to watch for. In the skill's science guidance, part of Anthropic's anthropics/k12-teacher-skills repository, Claude is told to prefix every look-for in the observation template with its dimension. The three dimensions are Science and Engineering Practice, Disciplinary Core Idea and Crosscutting Concept. The stated purpose of the prefix is to let the teacher see which dimension they are watching for.